A genealogy site's webhook handler for Claude Managed Agents looks up the session named in every incoming event. It works until a user discards a finished family-tree search, at which point the lookup has nothing to return.

Payloads are thin, carrying only the event type and IDs, so fetching is the normal move. Deletions are the exception. After `session.deleted`, `vault.deleted`, `vault_credential.deleted`, `agent.deleted`, `deployment.deleted`, `environment.deleted` or `memory_store.deleted`, no object remains, and the event itself is final. With the Python SDK (`mark_gone` and `notify_user` are app code):

```python
event = client.beta.webhooks.unwrap(
    request.get_data(as_text=True),
    headers=dict(request.headers),
)
data = event.data
match data.type:
    case "session.deleted":
        mark_gone(data.session_id)
    case "session.status_idled":
        notify_user(client.beta.sessions.retrieve(data.session_id))
```

Delivery order is not guaranteed, and a `.deleted` event can arrive before the `.archived` event for the same resource.